Sometimes a Ruby developer wants to send the Claude API a parameter that is undocumented, or to read an undocumented field from a response. Reading takes brackets and a symbol on the response object, as in `message[:my_undocumented_property]`. For sending, the Anthropic Ruby SDK accepts a `request_options:` hash on any endpoint, where the query string takes `extra_query`, the body takes `extra_body` and headers take `extra_headers`.

```ruby
anthropic = Anthropic::Client.new
message = anthropic.messages.create(
  max_tokens: 1024,
  messages: [{role: "user", content: "Hello, Claude"}],
  model: :"claude-opus-5-6",
  request_options: {
    extra_headers: {"my-header": "example"},
    extra_body: {my_body_parameter: "example"},
    extra_query: {my_query_parameter: "example"}
  }
)
puts(message[:my_undocumented_property])
```